**Our older integration forces a tool call, sets sampling parameters, and starts Claude's reply for it. Which of those tricks still work on Claude Opus 5.6?**

None of them do. Claude Opus 5.6 doesn't let you force a tool call, and it rejects both sampling parameters and prefill, which is the practice of writing the start of the assistant's turn yourself. The cleanup by starting model is:

* **From Claude Opus 5, 4.8, 4.7, 4.6, 4.5, or 4.1, or Claude Sonnet 5:** Change forced tool use to `auto`.
* **From Claude Opus 4.6, 4.5, or 4.1:** Delete the sampling parameters.
* **From Claude Opus 4.5 or 4.1:** Delete prefilled assistant turns.

An integration on Claude Opus 4.5 or 4.1 therefore has all three steps.